The `/pdf-viewer:sign` command of Anthropic's PDF Viewer plugin also handles initials on every page of a PDF. For that case it tells Claude to create one `image` annotation per page and batch them all in a single `add_annotations` call to the `interact` tool. For a two-page document, the call could look like this:

```json
{"action": "add_annotations", "annotations": [
  {"id": "sig1", "type": "image", "page": 1,
   "imageUrl": "/path/to/signature.png",
   "x": 400, "y": 700, "width": 150},
  {"id": "sig2", "type": "image", "page": 2,
   "imageUrl": "/path/to/signature.png",
   "x": 400, "y": 700, "width": 150}
]}
```